**Test connection passes, so why do my sessions fail with EPROTO?**

*I assumed a green **Test connection** in Claude Desktop meant the LLM gateway setup was finished. Sessions still die with `Unable to connect to API (EPROTO)`, and a colleague sees `No required SSL certificate was sent`.*

A passing **Test connection** doesn't rule this failure out. In Claude Desktop on third-party (3P), both messages can appear when your gateway requires a client certificate, meaning a TLS certificate that the device presents to the gateway, and Claude Code has none to present. The sessions fail even though the test succeeded. You and your colleague may well be seeing the same problem under two different messages. The fix is to set up a client certificate on the device.